**What does Tanium Cloud do?**

Tanium Cloud gives teams real-time visibility and control across their endpoints, the devices that an organization manages. In Anthropic's description, it helps IT and security teams find and fix three kinds of problems: vulnerabilities, misconfigurations and missing patches. It is listed on Claude Marketplace, where teams find partner tools and services to help them get more from Claude. Anthropic announced it there on November 4, 2026, among the products and agents for securing code and systems.